A market-research tool caps how much each agent session may spend. Partway through a long competitor analysis, the analyst types a follow-up question and the app receives status 400.

One cause to check in Claude Managed Agents (beta, header `managed-agents-2026-04-01`) is the session's budget. In a session with async tools, the API rejects a `user.message` event with a 400 once the session has reached that budget.

The fix is to raise the budget or remove it, and then send the question again. A developer who raises it should mind the unit: a Managed Agents budget's amount is in cents, so "500" means $5. The research tool could offer the analyst both choices when the cap is reached, a higher amount or no budget at all.